A quality lead must decide how to test whether an automated coder is good enough, and what to do once the test stops telling candidates apart. Jane Street's approach, described in Anthropic's case study of the trading firm, addresses both. Its internal evaluations grade an AI agent's work on quality, accuracy and trustworthiness, comparing it against work Jane Street's own engineers have already done. Capability on those evaluations climbed quickly: models that once passed just 1% of the tests eventually outgrew them. Jane Street responded by building a harder agentic coding evaluation, and that harder test is the one on which it compared Claude Fable 5.1 with Fable 5.